**Setting `"error"` will not catch a cross-account replay**

A developer who wants lost reasoning to fail loudly might set `prefix_mismatch_behavior` to `"error"`. That works for edited histories, yet it does nothing when a conversation moves to an unlinked account. Claude Sonnet 5.5 thinking blocks are then dropped and the call succeeds, since the cause is account routing and no edit is involved. In a mixed history, blocks from earlier models escape the account rule while the Claude Sonnet 5.5 ones fall under it. The reason code for this case is `organization_binding_mismatch`.